**Big picture, please, before any code: what steps does using Anthropic's tool runner involve?**

There are two. First, you define each tool with the helper that your SDK provides. Second, you pass those tools to the tool runner, the beta SDK feature that executes them when Claude calls them. In the Python SDK, step one is decorating a function with `@beta_tool`, and step two is listing it in `tools`:

```python
from anthropic import Anthropic, beta_tool

client = Anthropic()

# Step 1: define the tool
@beta_tool
def calculate_sum(a: int, b: int) -> str:
    """Add two numbers together.

    Args:
        a: First number
        b: Second number
    """
    return str(a + b)

# Step 2: hand it to the tool runner
runner = client.beta.messages.tool_runner(
    model="claude-opus-5-6",
    max_tokens=1024,
    tools=[calculate_sum],
    messages=[{"role": "user", "content": "What's 15 + 27?"}],
)
for message in runner:
    print(message)
```

The helper names differ in other SDK languages, but the order stays the same: define the tools, then let the runner run them.